A wrong figure in a loan process could bring questions from regulators, and that risk sat behind the data entry that MVB Bank's loan operations staff once did by hand. Before the bank automated the work with Claude, employees read each loan file, extracted the numbers a process called for, and typed them into MVB's systems themselves. Anthropic's case study describes this as the bank's starting point.